**Claude is calling a host that shows up nowhere in my Claude Tag Bundle's domain list. Is the list dropping rules made in the web UI?**

Entries added in claude.ai are included, so that's not the gap. The list leaves out hosts that credentials allow, since requests that a credential matches need no domain entry. Read the Bundle's credentials alongside its domain entries (the host allow and block rules) when you audit. If neither explains the access, the network access setting of the channel's environment, Claude's sandbox, governs unmatched requests.

Some listed items can be read-only entries, which the API can't update or delete. The Claude Tag API is a beta feature for Claude Enterprise organizations only.